**Anti-formatting language: delete it or make it conditional**

Anti-formatting language is prompt text written to stop earlier Claude models from overusing bullets and bold in chat. Claude Fable 5.1 has the opposite tendency: it bolds less and is less likely to use headers, lists or quotation marks. Such language should be removed, or replaced by a rule that says when formatting fits. A suitable rule permits lists on request or when multifaceted content is clearer with them, drops bullets, headers, lists and bold when the person explicitly asks for minimal formatting, and keeps conversational, personal or emotional exchanges in plain prose.